**Concurrent calls with async tools**

Async tools in Claude Managed Agents (beta) allow calls to run at the same time. This holds even when the calls change the same files, so touching a common file does not keep two calls apart. Concurrency is permitted and never promised: the API doesn't guarantee that any two calls overlap.